**The `text` block and its `citations` field**

A `text` block is a content block in a Claude Messages API response. It has a `text` string and a `citations` field, which is either null or an array of citations supporting that text. The type of citation returned depends on the type of document being cited:

- A PDF results in `page_location`.
- Plain text results in `char_location`.
- A content document results in `content_block_location`.

A block without citations can look like this:

```json
{"type": "text", "text": "Hi, I'm Claude.", "citations": null}
```